An IT administrator, Bruno, supports developers who use Claude Code behind a TLS-inspecting proxy. Their machines set only `ALL_PROXY`, and after an update Claude Code stops fixing certificate problems on its own.

Claude Code 2.1.319 changed the automatic certificate repair behind a TLS-inspecting proxy: it no longer runs when `ALL_PROXY` is the only proxy variable set. The fix is to set `HTTPS_PROXY` to the proxy's http:// URL instead, as in this example with a placeholder address:

```bash
export HTTPS_PROXY=http://proxy.example.com:8080
```

Bruno should also check a second proxy change in the same release. Where the host manages the network, settings files can no longer set `CLAUDE_CODE_PROXY_RESOLVES_HOSTS`. It has to be set in the process environment, so any value Bruno placed in a settings file on such hosts must move there.